Three administrative controls for the local Microsoft 365 connector in Claude Desktop on 3P each map to an optional field of its `managedMcpServers` entry. To block content by Microsoft Purview sensitivity label, list the labels in `sensitivityLabels`. To lock approval behavior tool by tool, use `toolPolicy`, the same field that any managed server takes. To decide the lifetime of Microsoft Graph tokens and the speed of revoking them, set `continuousAccessEvaluation`, which takes `enabled` (the default) or `disabled` and is ignored by versions before Claude Desktop 1.49585.0.

```json
"continuousAccessEvaluation": "enabled"
```